**Whiteboard MCP scopes**

The Zoom Whiteboard MCP server, one of Zoom's hosted Model Context Protocol surfaces, advertises the scopes it supports through OAuth protected-resource metadata. The zoom-mcp skill of the partner-built Zoom plugin for Claude, in the anthropics/knowledge-work-plugins repository, lists the scopes that this metadata currently exposes:

- `whiteboard:write:whiteboard`
- `whiteboard:read:list_whiteboards`
- `whiteboard:read:whiteboard`

That makes three scopes, fewer than the seven currently exposed for the separate Zoom MCP server.